**Our onboarding job ran twice last night. Will the Claude API have merged the repeated user profile requests, since each one had the same customer ID?**

No, each call made its own user profile. `POST /v1/user_profiles` isn't idempotent, so two calls for one end customer leave you with two user profiles and two different `uprof_` IDs. The customer ID you sent in `external_user_details.reference_id` doesn't prevent this. That field holds your own stable identifier for the end customer, and it doesn't have to be unique, so a match with an existing user profile changes nothing.

Deduplication has to happen in your code. Save the opaque `uprof_` ID that the first call returns, have the job look for a stored ID before it creates anything, and reuse that ID on every request for the customer.